**Our research team needs more effort than everyone else. If I give their custom role its own default model in Claude Enterprise, can I raise their effort cap above the company-wide one?**

No. An effort cap is the highest effort level that members can select for a model, and a custom role on a Claude Enterprise plan can't set one higher than the organization's cap for that same model. The organization's cap is the ceiling for every role.

Choosing a default model for the role doesn't remove limits either. If the role already has an effort cap for that model, the cap still applies when the model becomes the role's default. When a default effort level is higher than a cap that applies to a member, that member's conversations start at the highest level they're allowed.